The work queue `stats` and `stop` calls (`client.beta.environments.work.*` in the SDK) monitor and control work in a Claude Managed Agents self-hosted environment. They are control-plane calls in beta, so requests carry the `managed-agents-2026-04-01` beta header. Authenticate them with `x-api-key`. The environment key, which is generated in the Console and which a worker reads as `ANTHROPIC_ENVIRONMENT_KEY` to poll for work, is not the credential for these two calls.